A university IT group must decide which of its no-reasoning workloads to upgrade this term: an agent that cleans up course pages, a syllabus drafter, a sorter that routes incoming emails by department, and a live help window for students.

Claude Sonnet 5.6 (`claude-sonnet-5-6`) can't have thinking disabled, and thinking takes time, so the recommendation for Messages API code that ran without it depends on the use case. Coding, agent and document workloads should move to Claude Sonnet 5.6, which covers the cleanup agent and the drafter. Classifiers should move too, so the email sorter goes.

Chat and support is the exception. The advice is to test first, because replies from Claude Sonnet 5.6 can start later. The group tries the help window at `low` effort, with `max_tokens` raised by about 1,024, and measures the wait before committing.